Claude Fable 5.2 charges more than its base input price to write to the prompt cache and far less to read from it. With MTok meaning one million tokens, a 5-minute cache write is $10 / MTok and a 1-hour cache write is $16 / MTok, compared with $8 / MTok for ordinary input. A cache read on Claude Fable 5.2 is $0.20 / MTok, or 2.5% of the base input price.